A security team that wants to know who accepted a risk on the claude.ai Security posture page, and when, needs a record of changes. New attestations, edits to attestations and cleared attestations each produce such a record, called an activity or an event. An attestation that ends automatically, for example at its end date, produces one in some cases only, so the absence of an event does not prove the attestation is still in effect. These records come from the Activity Feed of the Compliance API.